**Q: I'm building a little status badge for Claude Managed Agents sessions on Amazon Bedrock. Which events tell me what state a session is in?**

The beta API has four session status events:

- `session.status_running`: the session is active and the agent is working.
- `session.status_idle`: the agent has paused and is waiting for user input.
- `session.status_rescheduled`: the session is recovering from an error state and has been rescheduled for execution.
- `session.status_terminated`: the session has ended, through either an error or completion.

Because termination covers both outcomes, don't show it as a failure on its own. You can fetch selected types with the `types[]` filter on List Events:

```
GET /anthropic/v1/sessions/{session_id}/events?types[]=session.status_idle&types[]=session.status_terminated
```